Confirming the user's business structure comes before any tax calculation, and when the structure remains uncertain, the fallback is sole proprietor math with that assumption noted. Claude receives these instructions from the tax-season-organizer skill in Anthropic's small-business plugin. The reason concerns S-corp owners: the skill's gotchas file states that self-employment tax reaches only an S-corp shareholder's W-2 wages, not K-1 distributions, so charging it on the owner's full income would be a mistake.